# What a Message Batch result contains

In the Claude API's beta Message Batches API, a Message Batch carries many Message creation requests, and the outcome of processing one request is described by the type `BetaMessageBatchResult`. It is a union type, which means that any given result is one of several alternatives. Four alternatives exist:

```
BetaMessageBatchResult = BetaMessageBatchSucceededResult or BetaMessageBatchErroredResult or BetaMessageBatchCanceledResult or BetaMessageBatchExpiredResult
```

The content of a result depends on how far processing went. A successfully processed request yields a Message output. A request whose processing failed yields an error response. A request that was never attempted yields the reason for that, and cancellation and expiration are examples of such reasons. Failure and non-attempt are therefore reported differently: the first comes with an error, the second with a reason.

Cancellation starts with a call to `POST /v1/messages/batches/{message_batch_id}/cancel`, which is allowed at any point before the batch's processing ends. The batch then enters the `canceling` state. While it is `canceling`, the system may still complete any in-progress, non-interruptible requests before it finalizes the cancellation, so canceling a batch does not guarantee that all of its requests go unprocessed.

Results are fetched per batch. A request to `GET /v1/messages/batches/{message_batch_id}/results`, with the batch's identifier filled in, returns them as a stream, and the format of that stream is a `.jsonl` file.